Eight mismatch classes cover the keys that do not line up when a plant's exports and connector data are joined in Claude for Manufacturing. Each unmatched key is assigned to one class and comes with a proposed correction, instead of being reported only as part of a count. Nothing is changed without the user's yes. This is the behavior specified for `data-consolidate`, the skill in Anthropic's plugin that builds the working dataset.